# Worked example: will applying the HIPAA configuration delete Cowork tasks?

Two IT administrators at Claude Enterprise organizations are preparing Cowork (local mode), which means local Cowork sessions in Claude Desktop. Each wants to know what happens to members' local work.

**Organization A has enabled HIPAA for chat only.** It has neither the unified HIPAA configuration nor the earlier configuration for Claude Code (local mode) and Cowork (local mode). After the HIPAA configuration is applied, members' computers can permanently delete Cowork (local mode) tasks that have been inactive for 30 days, or for the cleanup period the administrator sets. With the 30-day period, a task that has been inactive for 45 days can be deleted, while a task used last week has not reached the limit. The administrator asks members to back up local work before the configuration is applied.

**Organization B has the earlier (local mode) configuration and is moving to the unified one.** The move itself doesn't delete local work. The cleanup that already runs on members' computers continues, so inactive tasks remain subject to deletion.

**What both share.** The Cowork (local mode) setup is written for either configuration, unified or earlier. Applying the configuration can turn Cowork off, so each administrator plans two follow-up checks for afterward: that Cowork is on, and that the HIPAA configuration is confirmed in Claude Desktop.